**Lifecycle hooks in the Claude Agent SDK (Python)**

`PreToolUse`, `PostToolUse` and `UserPromptSubmit` are lifecycle hooks in the Claude Agent SDK for Python. A hook is a callback that the SDK fires on its own when an event occurs, for example when a tool is about to run or a user submits a prompt. Because the SDK triggers them automatically, the developer does not have to intercept those moments manually, which is what an agent built on the raw Messages API would require.